**`hosting/Dockerfile` for the research agent**

The Dockerfile in the Claude Cookbook's hosting notebook (May 22, 2026) packages three things: the Python research agent, the Claude Agent SDK, and the Claude Code CLI that the SDK drives under the hood. Run the build from `claude_agent_sdk/`, not from `hosting/`, since the image also needs `research_agent/` and `utils/`:

```bash
docker build -f hosting/Dockerfile -t research-agent .
```